**A supervisor that outlives the stop command, by platform**

What to do about a Claude Code supervisor that survives `claude daemon stop --any --keep-workers` depends on the operating system. Windows users end it with `taskkill /PID <pid>`, the action for the message `supervisor (pid=<pid>) is still running`. Users on macOS or Linux give the process time to exit and reboot if that never happens, which is the action for `is still running after SIGKILL`. Once the old process is gone, `claude agents` starts a new supervisor for background sessions and opens agent view, which is in research preview.